**MCP server loading in Claude Code**

MCP servers connect Claude to external services and tools. In Claude Code, a connected server's tool names and server instructions load at session start. The full JSON schemas stay deferred until Claude needs a specific tool. Tool search is on by default, so MCP tools that sit idle consume minimal context during the session.